A first-time contributor gets an automated review with a few small suggestions and can't tell whether they must be fixed before the change can go in. Suppose the review came from the `review-pr-ci` command in the anthropics/claude-cookbooks repository. The recommendation then tells him.

That command defines three review outcomes, each tied to a flag of `gh pr review`:

- **APPROVE** (`--approve`): the code looks good and no significant issues were found.
- **REQUEST_CHANGES** (`--request-changes`): there are critical issues that must be fixed before merging.
- **COMMENT** (`--comment`): there are suggestions or minor issues that don't block merging.

The command tells Claude to choose among them in its third step, based on the code review findings. A COMMENT on his pull request would mean the points don't block merging, while REQUEST_CHANGES would mean fixes have to come first.